An online tutoring platform is about to launch a tier for customers that it hasn't marked as eligible for extra safeguards. During a prelaunch review, an engineer notices an organization-wide setting that another team enabled and asks whether it could block the new tier's traffic.

The setting is Access Transparency, and it can. On Claude Platform, requests for customers without Enterprise Frontier Safeguards (EFS) go through the workspace without EFS and carry the ID of an unmarked user profile. If Access Transparency is on for that workspace, or for the whole organization, Anthropic can refuse these requests because the user profile isn't approved.

The engineer should check both levels, since either one is enough to create the risk. When it's on at either level, the platform asks its Anthropic account team how to serve these customers, and does so before sending any of the requests.